**I assumed every 400 from Create Plugin meant a bad `Content-Type` charset. Are there other 400 codes I should branch on?**

There are two more. Besides `unsupported_charset`, the Create Plugin endpoint of the Claude Enterprise Plugins API (`POST /v1/organizations/plugins`) can return `cmek_key_disabled` and `cmek_key_network_blocked`, and both come with HTTP status 400. Because the three share a status, tell them apart by the value of `error.details.error_code` in the response body, and apply the charset fix only when the code is `unsupported_charset`. General HTTP errors can also come back from this endpoint, so keep a default branch.

This API serves Claude Enterprise organizations only, excluding those with HIPAA readiness enabled, and it is not available to Claude Platform (Claude Console) organizations.